**The five-minute limit for Claude Code setup scripts**

The five-minute limit decides whether a Claude Code cloud environment gets cached. A setup script whose total runtime stays under roughly five minutes lets the environment cache, a filesystem snapshot reused by later sessions, build. Setup that takes longer isn't cached. Two techniques shorten the script: run independent installs in parallel with `&` and `wait`, and move any single download that won't fit into a SessionStart hook that launches it in the background.